Custom instructions in Claude apply broadly to all of a user's conversations. Skills, which are folders of instructions, scripts, and resources, differ in scope: each is task-specific and loads only when it is relevant to the request. That selective loading makes skills better than custom instructions for specialized workflows.